**Q: What changed for Sourcegraph's staff and product process once feedback analysis was automated with Claude?**

Anthropic's case study reports two kinds of change. For employees, automating much of Sourcegraph's feedback process with Claude freed them to focus on high-value tasks and to act on insights quickly, which increased overall productivity. For the product, the study says Claude created a feedback loop between community input and product development, a cycle meant to keep Sourcegraph's products evolving in line with user needs and expectations. Sourcegraph, a code intelligence company, got these results by integrating Claude for Work into its feedback analysis workflow.